**Sizing a tagging scheme for Claude projects. What are the hard caps?**

The project tags beta in the Claude Admin API has four limits:

| What | Limit |
| --- | --- |
| Active tag keys in an organization | 64 |
| Tags on a project after a request | 16 |
| Tag keys in one request to set tags | 64 |
| Active values on a tag key's list | 250,000 |

Two of these count things that people tend to overlook. The 16 tags on a project include tags whose tag key is archived, so an archived key's tag still takes a slot. The 64 tag keys in one request include removals as well as tags that you set.